Tasks in unified Claude, the Claude Enterprise experience that merges chat and Cowork, run in the cloud. Because of this, they continue across devices. A user can start a task on desktop, step away from the computer, and then check on it or pick it up from web or mobile, if the organization allows it.